Replacing the new self-hosted Claude Managed Agents release with the previous one on Docker Compose involves two directories. Shutdown happens in the new release's directory, sandboxes first with `docker compose stop sandbox` and everything else with `docker compose down`. Startup happens in the old release's directory, using a command that holds until the server is ready:

```bash
docker compose up --build -d
```